With a spreadsheet open and a chat window beside it, a research technician hesitates over whether to paste. Until now her method has been gut feeling. The Claude Academy course AI Fluency for Scientists (beta) gives her three questions to ask before sharing anything with an AI tool such as Claude:

- Whose data is it?
- Could the data identify a person?
- Does your agreement with this tool cover this data?

She runs the spreadsheet through each one: she checks whether it belongs to her lab or to someone else, looks for anything that could point to a person, and confirms what the agreement with the tool covers. The course notes that some sharing decisions are easy and many are not, and the questions are meant to help her decide.